# Code review: a shell launcher that sets the Claude Code advisor

The change under review starts Claude Code with an advisor, the second model that Claude consults mid-task. Teammates run the script with different main models.

```bash
claude --advisor claude-haiku-5-5
```

**The flag is real.** One reviewer couldn't find `--advisor` in `claude --help`. Claude Code omits it there, but it works. It overrides `advisorModel` for the launched session and leaves each teammate's saved setting untouched.

**State the minimum version.** Haiku 5.5 needs Claude Code v2.1.293 or later, whether it is the main model or the advisor. If the script later changes models, note that Fable 5.1 needs v2.1.257 or later, Fable 5.2 needs v2.1.321 or later, and both need Fable access. Sonnet 5.5 advising Opus 4.7 or Opus 4.8 needs v2.1.287 or later.

**List the main models that fit.** Haiku 5.5 is accepted by Haiku 4.5, Sonnet 4.6, Opus 4.6, Sonnet 5 and Haiku 5.5. Their other options differ. Haiku 4.5 and Sonnet 4.6 also take Fable, Opus or Sonnet. Opus 4.6 takes Fable, Opus or Sonnet 5 or later. Sonnet 5 and Haiku 5.5 take Fable, Opus 4.7 or later, or Sonnet 5 or later.

**Handle a failed launch.** Claude Code exits with an error if the main model lacks advisor support, if the requested model can't advise (Haiku 4.5 is an example), if an `availableModels` allowlist excludes it, or if Fable is requested before a required usage-credits consent. A background session starts without the advisor in those cases.

**Plan for removal.** The advisor is deprecated and turns off in January 2027 unless `CLAUDE_CODE_ENABLE_DEPRECATED_ADVISOR` is `1` on v2.1.353 or later.